Is the agent waiting on the user, or did it stop for another reason? A Claude Managed Agents client answers this by reading an object whose `type` states the cause. The value `"requires_action"`, for instance, means that the user must act, and it can arrive with `event_ids` such as `["sevt_123"]`. The object is the `stop_reason` field, delivered on the `session.status_idle` event.

```json
{"event_ids": ["sevt_123"], "type": "requires_action"}
```